**A thinking partner for product questions**

How Might We, Jobs-to-be-Done, First Principles, and Opportunity Solution Trees are among the frameworks that Anthropic's Product Management plugin uses for product brainstorming. They support generating divergent ideas, testing assumptions, and exploring strategy. A user who has a strategic question, a problem space, or a product idea to work through with a thinking partner starts such a session with the `/brainstorm` command.